**Exporting local events to your own tools**

Prompts, responses, and tool inputs travel inside Cowork events by default when a Claude Enterprise organization exports local activity to its own tools, and any of them may hold protected health information. Switching that content off is something IT staff do computer by computer. The export mechanism is OpenTelemetry, which carries local Claude Code and Cowork events. Even with the unified HIPAA configuration applied, the Business Associate Agreement gives no coverage to the data it exports.